**Keeping settings in step with a Git repository**

Elena's platform team stores its desired configuration in Git, and a Rust program brings their Claude Platform organization in line by adding missing entries, changing edited ones and retiring removed ones. The entries she is wiring up next are federation rules. The Anthropic Rust SDK manages them through the beta resource `client.beta().organization().federation().rules()`.

The program reads the current state with `list(RuleListParams)`, a GET on `/v1/organizations/federation_rules` that returns a page, `Page<BetaFederationRule>`. It adds a rule with `create(RuleCreateParams)`, a POST to the same path. On `/v1/organizations/federation_rules/{federation_rule_id}`, `retrieve(RuleRetrieveParams)` is a GET and `update(RuleUpdateParams)` is a POST. Rules have no delete method, so a removed entry goes to `archive(RuleArchiveParams)`, which sends `POST /v1/organizations/federation_rules/{federation_rule_id}/archive`. Every method except `list` returns `BetaFederationRule` when awaited.

```rust
// params is a RuleArchiveParams; awaiting yields BetaFederationRule
client.beta().organization().federation().rules().archive(params).await
```